**Looking up a single Claude Tag credential without its secret**

To inspect one credential that a Claude Tag Bundle holds for an outside service, send a GET request to `/v1/organizations/claude_tag/bundles/{bundle_id}/credentials/{credential_id}` on the Claude API. The secret is left out of what comes back, so this call cannot be used to read or recover the secret value. The operation is part of the beta Claude Tag organization API, and its name is Get Bundle Credential.